A platform engineer named Hiro has a branch ready with a single new file, the charter for his Model Context Protocol (MCP) interest group. Before opening the pull request he asks a teammate whether one file is all it takes, since his diff looks rather small.

It is not complete yet. A pull request that submits an MCP group charter to the `modelcontextprotocol/modelcontextprotocol` repository adds three things:

1. The charter file, here `docs/community/interest-groups/<name>.mdx`. A working group uses `docs/community/working-groups/<name>.mdx`.
2. A navigation entry in `docs/docs.json`, under Interest Groups for Hiro's group or under Working Groups for a working group.
3. A line under the "Current groups" list.

Hiro has the first item and still needs the other two in the same pull request, which a Core Maintainer will then review.